**Worked example: nesting Claude API spans under an application span with the Python SDK**

A service sends a message to a Claude Managed Agents session, and its developers want the API's work displayed inside their own trace. An OpenTelemetry destination already delivers the Claude API's spans to their observability platform, but those spans sit in separate traces, which is the default.

The link is the W3C `traceparent` header, from which the API reads the trace context of each request. After the team sets up SDK tracing in the application, the Anthropic SDK writes that header for them. They then make the SDK call from inside one of their own spans. Here `client` is an Anthropic client and `session` is an existing session:

```python
from opentelemetry import trace

tracer = trace.get_tracer("my-service")

with tracer.start_as_current_span("summarize_issues"):
    client.beta.sessions.events.send(
        session.id,
        events=[
            {
                "type": "user.message",
                "content": [{"type": "text", "text": "Summarize the open issues"}],
            },
        ],
    )
```

Three levels result. The `summarize_issues` span is the parent of the SDK span, and the SDK span is the parent of the API span. They appear as one trace only if all of them reach the same observability platform.

Two application settings shape the header. The sampler controls its sampled flag, and when the flag is off the API emits neither the request's span nor the spans beneath it. The propagator, the component that writes trace context into headers, is also the application's own. A service that uses something other than W3C trace context, B3 for instance, must add the W3C trace context propagator alongside it.